About an hour was the age limit that Claude Code v2.1.211 put on picking up an interrupted response after a restart; anything older was not resumed. That release also informed a background session that it had been restarted when the restart followed a crash. The age limit applied to restarted sessions that had been sent to the background from a conversation with the `←` key or the `/background` command.